Once prompt caching is in place, what is the next-largest free saving for agent work that runs with nobody watching? For jobs on the Claude API such as a backfill, a scheduled job or an evaluation run, the second-largest free lever is batch processing. The exception is a Managed Agents session, which cannot use it.